**Our office egress addresses change now and then. Is there an API for updating which IPs can reach our Claude organization?**

There is. The setting you mean is the organization's IP allowlist, and on December 9, 2026 the Admin API gained the ability to read it and to replace it. The capability launched in beta. It covered both Claude Console organizations and Claude Enterprise (claude.ai) organizations.

The two operations are read and replace, so a script that handles an address change can fetch the current allowlist, edit it, and send the updated list as the replacement. Before writing that script, look up the required credentials, the beta header, and the limits in the guide "Manage the IP allowlist with the Admin API."